Samir is preparing workstations for a test lab with almost no outside network access. He wants every optional behavior of Claude Desktop switched off and keeps losing track of which settings take `true` and which take `false`.

The Locked down security profile for Claude Desktop on third-party (3P), an example set of keys for air-gapped or maximally restricted environments, sorts this out. It sets `deploymentMode` to `3p`.

These keys are `true`:
- `disableDeploymentModeChooser`
- `disableEssentialTelemetry`
- `disableNonessentialTelemetry`
- `disableNonessentialServices`
- `disableAutoUpdates`

These keys are `false`:
- `modelCatalogEnabled`
- `isLocalDevMcpEnabled`
- `isDesktopExtensionEnabled`
- `skillCreationEnabled`
- `userPluginMarketplacesEnabled`
- `userPluginUploadsEnabled`
- `scheduledTasksEnabled`

The profile also sets tool, host, folder and collector keys, and Samir adds the inference-provider keys for his cloud. With this profile Anthropic receives no telemetry or logs and delivers no updates, so his team takes on both jobs.